**Moving Claude Code off an npm installation**

People who had installed Claude Code through npm began seeing a deprecation notification. It offered two paths: running `claude install`, or reading https://code.claude.com/docs/en/setup for other options. Better UI rendering performance, achieved using React Compiler, shipped at the same time. Both the notice and the rendering improvement belong to Claude Code 2.1.15.